Kwame, a systems administrator, is curious after a colleague logs in to Claude from a hotel in another city. He wants to know what gets written down about a login like that, and whether the login token itself sits on a server somewhere.

His company runs Claude Desktop with the Enterprise Admin Console, where Anthropic stores sign-in records. These cover browser sessions, sign-in attempts, and the tokens that Anthropic issues to users' apps at sign-in. For each session's secret and each token, Anthropic keeps a hash, a one-way fingerprint, and not the value itself.

A record can include details such as the person's email address, IP address, user agent, location down to the city, sign-in method, and the time. These tokens belong to the Claude account; Anthropic doesn't hold tokens from users' sign-ins to the inference provider.